**MCP connector: four platforms, all beta**

The MCP connector links Claude Managed Agents to Model Context Protocol (MCP) servers and carries beta status everywhere it is offered: the Claude API, Claude Platform on AWS, Claude Models on Google Cloud (Anthropic managed), and Amazon Bedrock. Its beta header is `managed-agents-2026-04-01`. Amazon Bedrock departs from the others on two points. AgentCore Gateways replace server URLs, and the default permission policy for MCP tools differs.